One handler at a law-office software maker treats every incoming call from Anthropic as a user prompt and raises an exception on anything else. Its author wants a dispatch that won't break when settings change.

The handler is an AI security server for Inference hooks, a Claude Enterprise-only feature. Each request body is called a frame, and its top-level `type` field identifies one of three hook events: `"prompt"`, `"tool_call"`, or `"file"`. In Python, with functions of your own:

```python
handlers = {"prompt": check_prompt, "tool_call": check_tools, "file": check_file}
verdict = handlers.get(frame["type"], handle_unknown)(frame)
```

The fallback is there because an unrecognized `type` value should be handled gracefully. The author should also avoid logic that depends on seeing all three kinds, because an organization can receive some frames and not others.